Priya leads a backend team at a logistics company, and she wants an add-on for Claude that deals with how a software system's business domain is structured. Before she suggests one to her team, she wants to know who built it and whether Anthropic has marked it in any way.

The plugin she finds is Domain Driven Design, listed among the plugins in the Claude marketplace on claude.com. Its listing answers both of her questions. The maker is given as Lex from SigmaStudioz, and the plugin carries the label "Anthropic verified".

To check this herself, Priya opens https://claude.com/marketplace/plugins/domain-driven-design. The "Anthropic verified" mark appears beside the plugin's description, and the credit line reads "Made by Lex from SigmaStudioz". She copies both details into her note to the team.